**Troubleshooting: a citation parser that crashes, misquotes or shows nothing**

These three problems arise in code that handles Claude API Messages responses with citations enabled. The samples treat the response as parsed JSON in Python.

**The parser fails on a missing `citations` key.** With citations on, `content` is a sequence of `text` blocks. Only the blocks that state a supported claim have a `citations` list. Linking words arrive in blocks that lack the field:

```json
[
  { "type": "text", "text": ". Information from page 5 states that " },
  {
    "type": "text",
    "text": "water is essential",
    "citations": [
      {
        "type": "page_location",
        "cited_text": "Water is essential for life.",
        "document_index": 1,
        "document_title": "PDF Document",
        "start_page_number": 5,
        "end_page_number": 6
      }
    ]
  }
]
```

Treat the field as optional, and keep the uncited blocks, since the answer reads correctly only when all blocks are joined in order:

```python
for block in content:
    print(block["text"], end="")
    for citation in block.get("citations", []):
        quotes.append(citation["cited_text"])
```

**The displayed quote doesn't match the document.** The code is probably showing the block's `text` as a quotation. That field is Claude's phrasing of the claim, "water is essential" in the sample. The exact passage, "Water is essential for life.", is in `cited_text`. Show `text` as the answer and `cited_text` as the evidence.

**Citations vanish after switching to streaming.** A stream handler that reads only `text_delta` drops them. Citations come inside `content_block_delta` events under the delta type `citations_delta`. Every such delta holds one citation, and the client appends it to the `citations` list of the `text` block that is currently open.